A backend maintainer dislikes owning hand-written code that reads an agent's events and answers its tool requests, and he asks whether a ready-made helper could do it. In the Sentry autofix quickstart in anthropics/claude-quickstarts, that loop lives in `drive()`, which follows each Claude Managed Agents session. `SessionToolRunner` can replace it, and it reconnects dropped streams:

```ts
client.beta.sessions.events.toolRunner(sessionId, {tools})
```

The swap costs some information. `SessionToolRunner` does not report `budget_reached` or `retries_exhausted` stops, and it does not report the agent's final message. Those gaps are why the quickstart reads the event stream itself. If the maintainer needs to know that a fix ended on one of those stops, or what the agent said last, the helper will not tell him.